A Claude API call made without a message thread contains the complete conversation, from the first turn to the latest. The client uploads all of it, and the API handles all of it again before the model starts. Prompt caching does not change this: a cached prefix (the repeated start of the prompt) spares the model from re-reading that content, yet the request still carries it. With a message thread, calls after the first send only their new messages.